**When a Claude Tag Bundle or target can't be found**

Detaching a Bundle target, looking for it under a Bundle it doesn't belong to, or having its channel or workspace cease to be set up in Claude Tag all lead to one result in the beta Claude Tag API (Claude Enterprise only): its valid ID gets `404`. For a Bundle, the causes are that no such Bundle exists or that a different organization owns it. Other errors in a well-formed request don't change that outcome, and the Bundle `404` is what comes back.